**Q: What are the different ways a connector's app can show up in a Claude chat?**

Interactive connectors in Claude have three display modes:

- **Inline cards** are compact components embedded in the conversation. They suit quick summaries, confirmations and single actions, like a message draft ready to send.
- **The side panel** keeps the connector open beside your chat, so you can keep chatting and watch it update. Its title bar lets you expand it to full screen.
- **Fullscreen view** handles complex work such as data visualizations, document editing or detailed project views, and the conversation input stays available.

The side panel is rolling out on the web and in Claude Desktop to accounts with the new Claude experience and isn't on Claude Mobile yet.